Cache lookup in Claude prompt caching runs in steps. First the system computes the prefix hash at the breakpoint, the block marked with `cache_control`, and checks for a matching entry. Without a match, it moves back a single block and tests the hash there, repeating as needed. Each breakpoint gets at most 20 checked positions, and the breakpoint counts as position one. When the 20 are used up with no match, the search ends, unless the request has another explicit breakpoint, in which case checking resumes from there.